A technology reporter has heard that an AI model did poorly on a test of finding one hidden sentence. She needs to know what the failure looked like: did the model make something up, or did it do something else?

The test was Gregory Kamradt's November 2023 needle-in-a-haystack evaluation, which planted a sentence about eating a sandwich in Dolores Park inside a long document of Paul Graham's essays and asked Claude 2.1 about the most fun thing to do in San Francisco. As Anthropic recounted on December 6, 2023, Claude 2.1 often reported that the document did not give enough context to answer, instead of retrieving the embedded sentence. Its replies were variants of "Unfortunately the essay does not provide a definitive answer about the most fun thing to do in San Francisco."